The lead agent for a language-tutoring app saved without complaint and ran fine for days. Then a developer started a session with an override that changed the geography in the lead's model settings, and the request came back with a 400 validation error.

Claude Managed Agents (beta) requires agreement on inference geography, the `inference_geo` value inside an agent definition's `model`. Either the agent and every agent it lists pin the same one, or none pins any. The rule covers both `subagents.predefined_agents` and `workflows.predefined_agents`, and a mismatch in either list is rejected.

Validation happens twice: when the agent is saved, and again when a session-create override alters any of the pins. Here the override left the lead out of step with its grammar and vocabulary helpers. Dropping that change restores agreement. Both lists belong to the `multiagent_20261001` type, which Amazon Bedrock lacks.